Running `ant beta:sessions connect` against a Claude Managed Agents session does two jobs. The first is observation: the command loads the session's transcript and keeps following it live while the agent works. The second is intervention, which takes three forms: sending a message, interrupting the agent, and allowing or denying a tool call that is waiting for approval. The command works on an existing session and needs `ant` CLI version 1.32.0 or later.

```bash
ant beta:sessions connect sesn_011CZkZAtmR3yMPDzynEDxu7
```